**255, 472 and 12: file name, path length and depth limits**

Three limits bound the paths in an upload to the Plugins API, which creates plugins and versions for Claude Enterprise organizations:

| Measure | Limit |
| --- | --- |
| File name length | 255 characters |
| Path length | 472 characters |
| Path depth | 12 levels |

The file name is counted as one of the 12 levels. If the archive wraps its contents in a top-level folder, that folder counts toward both the depth and the length of each path.